"Nobody sent anything, so why is it working again?" asks the developer of a game localization tool. Minutes earlier, she had dropped the agent's "upload build" ability while an upload request sat unanswered.

This is expected in Claude Managed Agents (beta) with async tools, where scripts make the agent's tool calls. On the primary thread, an update to the agent's tools can remove the tool of a call that waits for an answer. The server closes that call, and the script receives the error and carries on. The session can therefore move to `running` although the application sent no event.

The timing varies. The close can be deferred until the thread next runs, for example after the next `user.message`. If a teammate confirms the upload during that gap, the confirmation doesn't allow the call.